**Q: I assumed the intake.md from claude-for-legal's /demand-intake only stores the tool's own verdict on materiality. What's actually in the file?**

It stores two verdicts. The closing Materiality assessment records what the auto-heuristic says and also your own call: material, immaterial, or TBD at post-send.

The template opens with a work-product header and a status of `intake`, `ready-to-draft`, `drafted`, `sent` or `closed`. Sections then follow for Posture (which the draft skill reads), Parties, Triggering event, Legal / contractual basis, Desired outcome, Deadlines, Prior outreach, Distribution and, if applicable, Strategic. A Seed documents table comes just before the Materiality assessment.